The API keys page in the Claude Console, at `platform.claude.com/keys/api-keys`, is where you get a Developer API key for Claude Platform: you create one there. The Admin API is no substitute for this page. Its key management endpoints, List API Keys and Retrieve API Key among them, return a partly hidden hint of a key's secret and never disclose the secret itself.